A clean result after deleting a compromised Claude Enterprise MCP tunnel's credentials on Helm is a listing with no pods or Secrets from the install. Renewal pods that remain on Argo CD are the allowed exception. To reach that state, name each credential Secret of the install in the delete command, extending or changing the two names shown here:

```bash
kubectl -n mcp-tunnel delete secret mcp-tunnel tunnel-connect
```

Then confirm with this listing:

```bash
kubectl -n mcp-tunnel get pods,secrets
```